**Anthropic Software Directory Terms and Policy**

The Anthropic Software Directory Terms and the Anthropic Software Directory Policy are two documents that every server in Claude's Connectors Directory must comply with. Submitting a connector, which is an MCP server offered for listing, also commits the author to three further things: maintaining the connector's security and functionality, responding to security issues promptly, and providing accurate descriptions and documentation.